**Server-side fallbacks on refusal in the C# Vertex package**

Support for falling back on the server after a refusal reached the Vertex AI package of the Anthropic C# SDK on 2026-06-09. It arrived together with support for two models, claude-fable-5 and claude-mythos-5. Both the models and the server-side fallback support were part of Anthropic.Vertex version 0.5.0.